**What should happen to the output files after a clinical-note-extract run?**

They should stay local and be removed when the run is done. The clinical-note-extract skill, part of Anthropic's experimental Claude for Healthcare plugin, produces `records.json`, and that file carries whatever PHI (protected health information) was in the notes it was extracted from.

The run directory sits under this path:

```
~/.claude/data/healthcare/clinical-note-extract/
```

The skill's README says to treat that run directory as local working state. Two instructions follow: don't copy it to shared storage without explicit instruction, and delete it when the run is done.